**How many tools does the Xero plugin for Claude have? Any naming pattern?**

Twenty. The naming is nearly uniform: 19 of the 20 tool names start with the prefix `get_`, as in `get_cash_position`, `get_invoices`, `get_chart_of_accounts` and `get_connected_organisations`. The single exception is `show_invoices_summary`, the only one that begins with `show_`. That tool is separate from `get_invoices`, and both names appear in the plugin's tool list on the Claude marketplace, so take care not to write the summary tool with a `get_` prefix.